Reviewing the hosts that a self-hosted Claude Managed Agents server connects to tells you nothing about where an agent's commands can connect. If a sandbox is allowed to reach a given host, a command executed there can reach it too, whether the sandbox is a container, a VM, or something else. The reason is that commands run through a worker, a separate program whose network access is whatever you allow its sandbox.